Setting `cache_control` at the top level of a Claude Messages API request asks for automatic prompt caching without promising a cache entry. The system needs a block that is eligible to hold the cache breakpoint. If the last block does not qualify, it steps backward through earlier blocks and uses the nearest one that does, without telling the caller. If the search turns up no eligible block, caching is skipped for that request.